**Interactive UI for an MCP server**

An interactive UI is something a developer can add to an MCP server, the program that gives Claude tools it can call. With it, a tool shows its result inside the Claude conversation. The `roll_dice` tool from the "Build your first MCP server for Claude" quickstart is an example: it can be given a small UI that shows the dice it rolled right in the conversation.